**Which blocks take the `transformations` field: `document`, `image`, or both? I send PDFs, and some documents have images in their content.**

Only image blocks. In a Claude Messages request, a `document` block does not accept `transformations`, the field that carries `"oversized_image": "error"` for refusing automatic resizes. PDF pages are rasterized on the server at dimensions outside your control.

An image block nested within a document's content is a different matter: it takes `transformations` just as any other image block does. If you need dependable coordinates on PDF content, rasterize the pages yourself, resize them to fit the model's limits, and send them as images.